**Is there a Claude desktop app for Linux yet?**

Yes, in beta. On June 30, 2026, Anthropic announced that Claude Desktop was available on Linux as a beta release. The app brings three things together in one place: chat, Claude Cowork, and Claude Code. The Linux beta covers Ubuntu and Debian, so those are the distributions to have if you want to try it. Anthropic published the news in its changelog under the title "Claude Desktop is now available on Linux", tagged as Beta, with Desktop as the surface.